`data_complete`, `gaps` and `backfilled` are the required completeness fields of the pulse day record in the claude-for-manufacturing plugin. `data_complete` is true only when the planning, production output and downtime exports each cover the whole production day. `gaps` is a list of strings naming each missing, stale or partial input, and it is empty only when `data_complete` is true. `backfilled` is true when the first run's back-fill wrote the record rather than the run for that day.

```yaml
data_complete: true
gaps: []
backfilled: true
```